A 400 in response to a `user.message` in Claude Managed Agents (beta) can come from tool calls that the client has not yet answered. The fix is ordering: respond to the pending calls, then send the message. With async tools the message usually goes through anyway. The session state to look for is `idle` with `requires_action`.